**`origin: adapted_from_prior`**

`origin: adapted_from_prior` marks a geometry estimate produced by Path B of the `rfq-to-quote` skill in Anthropic's Claude for Manufacturing plugin, where a different part's model is adapted to a customer's drawing.

```
origin: adapted_from_prior
```

On such an estimate, `base_model_ref` holds the prior model and its version, while `document_ref` holds the new document. The skill states that the prior model is never overwritten, edited in place or saved. If someone asks to "just update the old model", Claude is instructed to decline in one line and save as new.